Python SDK 2.0.0, TypeScript SDK 1.0.0, and the other Claude client SDK and `ant` CLI versions published on October 21, 2026 brought two changes beyond sending API version `2026-10-21` by default. First, they contained breaking changes that did not depend on the API version. Second, their license was Apache 2.0, replacing the MIT License.